The S&P Global tear-sheet skill in anthropics/financial-services reports currency in US dollars, in millions by default. When company revenue exceeds $50B, it switches to billions with one decimal. Units are labeled in column headers, for example "Revenue ($M)", and not in individual cells. Table cells therefore hold plain numbers with commas and no dollar signs, so a revenue cell reads "4,916" rather than "$4,916".